While watching a session's events scroll past, a developer at a ferry operator looks for some special marker showing that the sailing-schedule lookup went to the internal Model Context Protocol (MCP) server. He sees only ordinary custom tool events and wonders whether his setup is wrong.

The setup is fine. In Claude Managed Agents (beta), an MCP tool that a self-hosted sandbox worker wraps as a custom tool is called the same way as any other custom tool. One lookup has three stages:

1. The agent emits `agent.custom_tool_use`.
2. The worker, running inside the ferry operator's sandbox, passes the call along the MCP session it holds open to the server on the company network, provided the call is allowed.
3. The server's response goes back from the worker as the `user.custom_tool_result` that the agent is waiting for.